**Q: I'm in-house and just set up the claude-for-legal IP plugin. I assume matter workspaces are on out of the box and I have to disable them?**

No, the default state is off. In the ip-legal plugin of Anthropic's claude-for-legal repository, matter workspaces (which keep one client's context separate from another's) are not something in-house users see, because those users run at practice level only. Workspaces turn on in two ways. The first is at cold-start, the interview that writes the practice profile, for users in private practice. The second is by editing the `## Matter workspaces` section of the practice-level CLAUDE.md, the file that holds that profile. An in-house user has nothing to disable.